The founder of a recipe-planning startup is adding four people to the company's Claude Console organization: a copywriter who tests prompts, an engineer who codes in Claude Code, a backend developer who needs keys, and an accountant. She doesn't want to give everyone full control.

Claude Console organizations have five organization-level roles, and all of them can use the playground:

| Role | Permissions |
| --- | --- |
| `user` | Playground |
| `claude_code_user` | Playground and Claude Code |
| `developer` | Playground and managing API keys |
| `billing` | Playground and managing billing details |
| `admin` | All of the above, plus managing users |

The copywriter gets `user`, the engineer `claude_code_user`, the backend developer `developer`, and the accountant `billing`. The founder keeps `admin`. Roles can be updated programmatically through the Admin API. This table applies to Claude Console only; Claude Enterprise organizations use a different set of roles, including owners and a primary owner.